# Choosing optional frontmatter fields for a skill in Claude Code

An Agent Skill's SKILL.md carries YAML frontmatter. Beyond `name` and `description`, each further field answers a particular need. Find the situation that fits yours.

**The skill calls the same few tools on every run, and approving each call is tedious.** Set `allowed-tools`. Claude may then use the listed tools with no permission prompt:

```yaml
allowed-tools: Read, Grep, Glob
```

The approval is temporary. It holds for the remainder of the turn in which the skill was invoked, and your next message clears it.

**You want your usual permission settings to apply to everything.** Leave `allowed-tools` out. Nothing is pre-approved in that case, and Claude follows its normal permission model for every tool.

**You want some tools pre-approved and the others handled as usual.** List only the first group in `allowed-tools`. Unlisted tools stay available. With the line above, a file edit is still possible, and it is subject to your normal permission settings.

**A tool must be unavailable while the skill is active.** Use `disallowed-tools`, a separate Claude Code frontmatter field. The tools named there are removed from the set Claude can use. Leaving a tool out of `allowed-tools` does not have this effect, because that field only grants and never restricts.

**The skill should run on a particular Claude model.** Add `model`, an optional field that Claude Code adds on top of the core fields defined by the agent skills open standard:

```yaml
model: sonnet
```

| Need | Field |
|---|---|
| Skip prompts for listed tools | `allowed-tools` |
| Normal permissions for all tools | omit `allowed-tools` |
| Remove tools | `disallowed-tools` |
| Pick the model | `model` |